**Can our security tooling block a file before claude.ai keeps it?**

*Our employees upload documents on claude.ai, and we run our own AI security server. Is there a way for it to reject an upload up front?*

Yes, for some files. The feature is called file checks, and it is part of Inference hooks. With file checks, your AI security server can allow or deny some of the files that members upload on claude.ai, and the decision happens before the file is stored. Mind the word "some": don't assume that every upload passes through the check. File checks went into beta on December 4, 2026, and that beta is for Claude Enterprise organizations.